**Requesting the content of a file that no tool generated**

The Claude API lets callers download only tool-generated files, such as those from the code execution tool. If a caller asks Download File (`GET /v1/files/{file_id}/content`) for a file marked `downloadable: false`, the answer is an HTTP 400 response instead of the content. Inside that response body, `error.details.error_code` is set to `file_not_downloadable`, which names this exact case.